Seven components divide up the work of managing community legal skills in one Claude marketplace plugin. Initial setup goes to cold-start-interview, and later profile changes go to customize. Searching is handled by registry-browser, while suggestions come from related-skills-surfacer. Updates to installed skills are checked by auto-updater, watched registries are checked periodically by registry-sync, and quieting an installed skill falls to disable. The plugin whose listing includes all seven is Legal Builder Hub.